Removing parts of a Ninout form from a Claude chat relies on tools prefixed `delete_`. For questions and their items there are `delete_question`, `delete_answer_item`, and `delete_sub_item`; for variables, `delete_variable` and `delete_questionnaire_variable`; for lookups, `delete_lookup` and `delete_ai_lookup`. Three more are `delete_complete_action`, `delete_service_integration`, and `delete_creative`. For retrieval, the available tools include `get_ai_lookup_request` and `get_ai_lookup_response`. These deletion and retrieval tools belong to the Ninout connector, Ninout's official plugin in the Claude marketplace.